**`client.beta.sessions.create` and its two prerequisites (Ruby)**

`client.beta.sessions.create` starts a Claude Managed Agents session from the Anthropic Ruby SDK, and it refers to two resources made earlier. One is an agent, returned by `client.beta.agents.create`, which holds the model, system prompt and tools. The other is an environment, returned by `client.beta.environments.create`. Creating the agent is the required first step, since a session needs an agent that already exists.

```ruby
# agent and environment were created beforehand
session = client.beta.sessions.create(
  agent: {type: "agent", id: agent.id, version: agent.version},
  environment_id: environment.id,
  title: "Quickstart session"
)
```